**Claude Code LLM gateway rollout: anything special for CI and WSL?**

*Laptops are done through managed settings. We still have pipeline runners, plus Windows developers who work inside WSL.*

Each of those needs separate handling. For CI runners, set `ANTHROPIC_BASE_URL` (the gateway address) and the gateway credential in the runner's own environment. For WSL on managed Windows machines, the deciding setting is `wslInheritsWindowsSettings`. Claude Code in WSL reads the Windows managed settings only if that setting is `true`. Without it, the gateway address and any `apiKeyHelper` that you deployed in the Windows managed settings aren't read from inside WSL, so turn it on when those developers should pick up the Windows configuration.